Players of a board-game rules referee can tap "Why?" under any ruling, but the drawer opens blank. The TypeScript handler appends `event.delta.thinking` from each `thinking_delta` event in the Claude API stream, and the request to Claude Opus 5.6 sets `thinking: { type: "adaptive" }`.

The handler is fine. The `display` setting inside the `thinking` object controls whether thinking text is returned, and its default is omitted on Fable 5/5.1/5.2, Mythos 5/5.1/5.2, Opus 4.7+ and Sonnet 5+. On those models the streamed thinking text is empty until the request opts in to summaries with `display: "summarized"`.

```typescript
const stream = client.messages.stream({
  model: "claude-opus-5-6",
  max_tokens: 64000,
  thinking: { type: "adaptive", display: "summarized" },
  messages: [{ role: "user", content: "Can I trade during another player's turn?" }],
});
```

On Claude Opus 5.6 and Claude Sonnet 5.6, each summary shows up only when its thinking block finishes.